An archived workspace on Claude Platform stays archived, because the step is one-way. Two groups of credentials are affected. Each Developer API key created for the workspace is itself archived within seconds. Keys scoped to the organization, which pick a workspace on each request, can no longer act in this one. The Claude Code workspace, which Anthropic creates automatically when a member first signs in to Claude Code with a Claude Console account, carries an added consequence: after it is archived, the organization's members can't sign in to Claude Code through Console billing.